**My plan is to call the Zoom API, catch a 401, and refresh the token then. That's the standard approach, right?**

Not according to the token-lifecycle guide in the partner-built Zoom plugin from anthropics/knowledge-work-plugins. It says explicitly not to wait for API 401 errors to trigger a refresh. A Zoom access token lasts 1 hour, and the guide's advice for User OAuth and Device Flow is to refresh before it expires, with a 5-minute buffer recommended. In practice you store the expiry time, compute the milliseconds remaining, and refresh once that value drops below 300000:

```javascript
const expiresIn = token_expiry - now;
if (expiresIn < 300000) {
  await refreshToken();
}
```